**I've always stopped reading a Managed Agents session at the first idle event. Now that my agent starts dynamic workflow runs, is that still enough to call the job done?**

It isn't. For a Claude Managed Agents session (beta) with workflow runs, two conditions must hold at a `session.status_idle` event: no run is open, and `event.stop_reason.type` is `"end_turn"`. A paused run doesn't keep the session `running`, so an idle can arrive with runs still open. Track open run IDs in a set, adding on `workflow_run.created` and removing on `workflow_run.status_ended`, and test both conditions in your idle branch.

Python:

```python
if not open_runs and event.stop_reason.type == "end_turn":
    break
```

TypeScript, inside a `for await` loop labeled `loop`:

```typescript
if (openRuns.size === 0 && event.stop_reason.type === "end_turn") break loop;
```

An idle that your own interrupt causes doesn't count as completion.